Sixteen tools prefixed `webex-` and five prefixed `vidcast-` add up to 21 in total. The prefix separates the two groups: `webex-get-space` is a Webex tool, while `vidcast-list-my-videos` is one of the tools for Vidcast videos. This is the tool set of the Webex Suite MCP, as shown on the Webex for Claude listing in the Claude marketplace.